The statistical-analysis skill in Anthropic's Data Analyst plugin (repository anthropics/knowledge-work-plugins) tells Claude not to remove outliers automatically. Claude is to investigate each one first and decide whether it is a data error, a genuine extreme value or part of a different population. Data errors, such as negative ages or timestamps in the year 1970, are fixed or removed. Genuine extremes stay in the data, and robust statistics such as the median in place of the mean are considered. A different population, such as enterprise versus SMB customers, is segmented out and analyzed separately.